**Email address missing (Claude for Government sign-in page)**

The **Email address missing** page in Claude for Government means that the agency's identity provider didn't send an email address when the person signed in. A tenant administrator can fix it in one of two ways: add an email attribute or claim in the identity provider, or name the attribute or claim under **Attribute mapping**.